**For a short client pilot, I plan to attach a user profile to our main workspace and delete the profile afterward. Any catch?**

Yes, and it would cost you that workspace. On Claude Platform, you attach a user profile (the record for one end customer, with a `uprof_` ID) by setting `user_profile_id` in Create Workspace or Update Workspace. To delete an attached user profile, you first have to archive the workspace, and archiving can't be undone.

Cleaning up after the pilot would therefore mean permanently archiving your main workspace. In the meantime, every inference request through that workspace would have to carry the pilot client's ID or be rejected. Attach the profile only to a workspace that you're prepared to archive for good.